**Who can reach Cowork from a browser or phone**

An Enterprise user who wants to work from the web or a mobile device needs an owner to enable Claude Cowork first. Team users have it on those platforms as a beta, and it is also offered on web and mobile to Pro, Max, and Ultra subscribers. On desktop the rule is simpler, because all five paid plans (Pro, Max, Ultra, Team, and Enterprise) include Cowork.